A landscaping supplier runs its Claude connector with Docker Compose on two machines. The developer notices that the first machine has a fresh certificate while the second still holds the old one.

This is expected for a Docker Compose install of the MCP tunnel stack in Claude Enterprise with a setup token or your own certificate authority (CA). Only the first host renews the server certificate, following the daily schedule created during setup. Added hosts do not renew, so he copies each new certificate to them.

To compare dates, he runs this shell command on every host, from the install's deployment directory:

```bash
sudo openssl x509 -in data/tls.crt -noout -enddate
```

An added host left with the old certificate will reach its expiry date, and an expired server certificate makes requests through the tunnel fail.